**When I write a `hostPattern` rule for Claude Code marketplaces, what string does the regex actually get tested against?**

A `hostPattern` entry in the managed `strictKnownMarketplaces` allowlist is a regex on the marketplace's host, and Claude Code derives that host from the source type:

- `github` sources are matched against `github.com`.
- `url` sources use the hostname in the URL.
- `git` URLs with a scheme, such as `https://` or `ssh://`, use the hostname in the URL.
- SSH addresses without a scheme, in git's `user@host:path` form, use the host between `@` and `:`. For `git@git.example.com:tools/plugins.git`, that is `git.example.com`.

Any other scheme-less `git` form has no host for this allowlist. `file` and `directory` sources have no host either, and they never match a `hostPattern` entry.